**Q: Do I have to re-download and re-encode a PDF for every prompt I run against it in a Claude batch?**

No. Encode it once and reuse the string in as many Message Batches API entries as you need, giving each entry its own `custom_id`. This Python example assumes `pdf_data` holds the base64-encoded PDF and sends two prompts to `claude-opus-5-6`, one specific question and one request for insights:

```python
import anthropic

document = {
    "type": "document",
    "source": {"type": "base64", "media_type": "application/pdf", "data": pdf_data},
}
prompts = {
    "my-first-request": "Which model has the highest human preference win rates across each use-case?",
    "my-second-request": "Extract 5 key insights from this document.",
}

client = anthropic.Anthropic()
message_batch = client.messages.batches.create(
    requests=[
        {
            "custom_id": custom_id,
            "params": {
                "model": "claude-opus-5-6",
                "max_tokens": 1024,
                "messages": [
                    {"role": "user", "content": [document, {"type": "text", "text": text}]}
                ],
            },
        }
        for custom_id, text in prompts.items()
    ]
)
```

Each entry still includes the document block. The batch processes asynchronously, and results are retrieved when it ends.